Which model requests did an agent make during a Managed Agents session, and which tools did the API run for it? Spans from the Anthropic SDK don't answer that, since the SDK traces the requests that your code sends and, in the Python, TypeScript, and Go SDKs, the tools that those SDKs run themselves. The agent's model requests and API-run tools show up in OpenTelemetry traces through API tracing, which covers the session and the work inside it.